**Q: We route Claude for M365 through our LLM gateway, and replies hang or fail instead of streaming in. What should I look at first?**

Verify that your gateway supports Server-Sent Events (SSE) pass-through. SSE connections carry the streamed response, and some proxy configurations strip or buffer them. When that happens, streaming responses can't reach the add-in, which the user in Excel, PowerPoint, Word or Outlook sees as a failure or a hang.

On the LLM gateway connection path, requests go through your gateway (LiteLLM, Portkey, Kong and others) to your chosen provider, so the gateway sits between the provider and the add-in. Review its proxy configuration and confirm that SSE connections pass through without being removed or held back.